The lead developer of a chess-coaching site wants the move-by-move game commentary from Claude Fable 5.2 to finish sooner. She has spent weeks tuning prompts, and she assumes that any quicker option means a smaller model that explains positions less well.

Fast mode avoids that swap. It runs the same model with a faster inference configuration, so intelligence and capabilities do not change. A fast request to Claude Fable 5.2 is still answered by Claude Fable 5.2. What differs is the rate of output, up to 2.5x higher output tokens per second than standard speed, and the price, which is premium.

On the Claude API, she keeps the model ID `claude-fable-5-2` and her prompts, and adds `speed: "fast"` to the Messages API request. Before doing so, she checks whether the model needs the `fast-mode-2026-02-01` beta header, since some models do.